# Worked example: exporting a set of scripts from an MCP App

A developer builds an MCP App, an interactive UI that renders in Claude, that exports helper scripts. The TypeScript view script sends them with `app.downloadFile`, available in `@modelcontextprotocol/ext-apps` 1.1.2 or later.

```ts
const file = (name: string, text: string) => ({
  type: "resource" as const,
  resource: { uri: `file:///${name}`, mimeType: "text/plain", text }
});

const { isError } = await app.downloadFile({
  contents: [
    file("clean.py", "print('clean')\n"),
    file("run.sh", "python clean.py\n"),
    file("run.bat", "python clean.py\n")
  ]
});
```

**First attempt.** No dialog appears, and `isError` is `true`. The cause is `run.bat`. Claude blocks `.bat`, along with extensions such as `.exe`, `.js`, `.jar`, `.dmg`, and `.lnk`. One refused file makes Claude refuse the entire request, so `clean.py` and `run.sh` aren't offered either.

**Second attempt.** The developer removes `run.bat`. The **Download files** dialog lists the two remaining files. Claude doesn't block every script type, and `.py` and `.sh` files are saved once the user confirms. Adding a `.js` helper would bring back the refusal.

**Third attempt.** The developer adds a diagram image as a third item, puts its data in the `blob` field, and forgets the `uri`. This failure looks different. The promise rejects, and the error's message includes `Invalid params for ui/download-file`, which signals a malformed request. An item without a `uri` produces this error, and so does a `blob` that isn't standard base64. The developer sets `uri` to `file:///diagram.png` and makes sure that `blob` holds standard base64 with no `data:` prefix.